The cold-start-interview skill sets up the ai-governance-legal plugin, part of Anthropic's claude-for-legal repository on GitHub. Early in the interview it checks which connectors the user has configured, looking for three kinds: document storage (Google Drive, SharePoint or Box), scheduled-tasks, and Slack. None of them is a requirement. The plugin's core features work with file access alone. Where a feature depends on a connector that is absent, that feature drops back to a manual alternative and does not fail silently.